Customers of a no-code agent builder see a size estimate before each run. The estimate comes from a script that measures the messages and the customer's own tools, and it reads low for agents with background jobs.

Those agents use async tools on the Claude Messages API, where a slow call is answered with `status: "running"` and finished later. Token counting supports such requests by the same rules as a Messages request, so the builder can replace its script with a real count. The count includes three things that the script missed:

1. The wait tool, which Claude calls when it has nothing to do until a result arrives.
2. The short text that the API adds to running results and late results.
3. Any call that Claude still receives after a compaction summary.